**Editing, Glossary and Proposal Tools in DataHub's MCP Server Compared**

DataHub's listing in the Claude marketplace says that its MCP server surfaces business definitions and vocabularies, along with runbooks and FAQs, so that AI agents share the same understanding as an organization's teams. Many of the server's tools are named for maintaining such definitions and other metadata, meaning descriptive information about data. Sorted by name, they fall into three groups.

| Group | Named subject | Tools |
|---|---|---|
| Metadata editing | Tags, terms, owners, properties, domains | `add_tags`, `add_terms`, `add_owners`, `add_related_terms`, `add_structured_properties`, `remove_domains` |
| Glossary | Glossary terms and their versions | `create_glossary_term`, `create_glossary_term_version`, `get_glossary_term_versions`, `compare_glossary_term_versions`, `propose_create_glossary_term` |
| Proposals and lifecycle | Proposals and lifecycle stages | `list_pending_proposals`, `accept_or_reject_proposals`, `propose_create_glossary_term`, `propose_lifecycle_stage`, `list_lifecycle_stages` |

The editing group corresponds to the listing's statement that the server can apply tags, glossary terms, owners and descriptions at scale. Five of these six tool names begin with "add", and `remove_domains` is the one that begins with "remove".

Three of the five glossary tools mention versions in their names: one for creating a version, one for getting versions and one for comparing them. The other two concern new terms.

One tool belongs to two groups. `propose_create_glossary_term` is both a glossary tool and a proposal tool, and it sits alongside `create_glossary_term`, so the server has one tool named for creating a term and another named for proposing its creation. The proposal group also pairs a tool for listing pending proposals with one for accepting or rejecting proposals, and a tool for listing lifecycle stages with one for proposing a stage.